**Three custom tools in one streamed Claude request. If I flag the first for eager streaming, do the other two inherit it?**

No, they keep the default buffering. `eager_input_streaming` is a field of an individual Claude API tool definition, and it switches off input buffering for that tool alone. In a streamed request, repeat it on every user-defined tool:

```json
{
  "name": "send_email",
  "description": "Send an email",
  "eager_input_streaming": true,
  "input_schema": {
    "type": "object",
    "properties": {
      "body": {"type": "string", "description": "Full email text"}
    },
    "required": ["body"]
  }
}
```

Your other two definitions each need the same `"eager_input_streaming": true` line. This advice holds only if your client can handle invalid JSON, since the flag gives up the API's usual validation of the input.